A newsroom editor gets data reviews from several people, each organized differently, and he loses time hunting for the serious problems. He wants a predictable layout.

The validate-data skill in Anthropic's Data Analyst plugin sets an output template called a "Validation Report". Each issue is rated High, Medium or Low severity, and each spot-checked metric is marked verified or discrepancy found. Running `/validate-data` on a reporter's analysis uses this structure:

```
## Validation Report

### Overall Assessment: [Ready to share | Share with caveats | Needs revision]

### Methodology Review
[Findings about approach, data selection, definitions]

### Issues Found
1. [Severity: High/Medium/Low] [Issue description and impact]
2. ...

### Calculation Spot-Checks
- [Metric]: [Verified / Discrepancy found]
- ...

### Visualization Review
[Any issues with charts or visual presentation]

### Suggested Improvements
1. [Improvement and why it matters]
2. ...

### Required Caveats for Stakeholders
- [Caveat that must be communicated]
- ...
```

The verdict comes first and the required caveats last.